How long can downloaded signing keys stay in memory? An administrator at a cinema chain finds that her OAuth authorization server holds remote keys for a full day, and the showtime-planning agents are about to depend on it.

Those agents run in a self-hosted Claude Managed Agents deployment. It signs workload authorization grants, JWTs that it trades for access tokens, and the authorization server verifies them with the key set at the deployment's `jwks_uri`.

A day is far too long. A fetched copy of that key set may be kept for 5 minutes at most, so she lowers the cache lifetime to that limit or below.

If she pasted the key set into the configuration instead of fetching it, a different rule would apply: each new set replaces the old one at once and as a whole. That includes the copy in any client registered for the deployment.